# How to Structure a Zoom Chatbot API Webhook Handler

A webhook handler is the code that receives event requests for a Zoom chatbot and acts on them. The partner-built Zoom plugin for Claude, published in Anthropic's knowledge-work-plugins GitHub repository, gives a four-item handler checklist in the webhook events reference of its Team Chat skill. The steps below follow the order in which the checklist lists them.

1. **Verify the request.** The checklist says to do this "per Zoom's verification guidance". It does not spell out a method, so the procedure comes from Zoom's own guidance.

2. **Parse the payload carefully.** The payload is the data that arrives with the request, and the checklist says to treat it as untrusted input. This is a separate item from verification, and the handler is expected to do both.

3. **Route by event type and action values.** The checklist names two routing inputs, so the event type is not the only thing to look at. For event types, the same reference lists five common ones that a handler will deal with: `bot_notification`, `interactive_message_actions`, `chat_message.submit`, `bot_installed` and `app_deauthorized`.

4. **Respond quickly.** The exact wording is "Respond quickly; do heavy work async if needed." Asynchronous work runs separately from the response, so the reply does not wait for it to finish. The advice is conditional: it applies when there is heavy work that needs it. The checklist gives no specific time limit for the response.